**My parser grabs content block zero and shows it to the user. That has never failed on Haiku 4.5. Safe to keep for 5.5?**

Change it before you switch. A Messages API response holds content blocks, and each block has a `type` field that says what kind of content it is. With Claude Haiku 5.5, code shouldn't treat the first block as the answer. Go through the blocks and select the ones you want by their `type`.

This change goes with the way Claude Haiku 5.5 configures thinking. A request that leaves out the `thinking` parameter runs with adaptive thinking, so review your parser even if your code never sets `thinking`. The same advice holds whether you are coming from Claude Haiku 4.5, Claude Haiku 3.5 or Claude Haiku 3.